Campers ask a booking assistant whether a lakeside pitch is free. So that it never guesses, the backend requires Claude Haiku 4.5 to call the availability tool. The developer then adds a token allowance for reasoning and hopes Claude will also reflect after each lookup. The first test request returns an error.

The allowance is extended thinking (`thinking.type: "enabled"` with `budget_tokens` on the Messages API), and it comes with two tool-use rules. First, forced tool calls return an error while it is on, so the request must drop either the forced call or the thinking budget. Second, thinking between tool calls needs a beta, so adding a budget alone doesn't produce reflection after each lookup.

Extended thinking is a deprecated legacy feature. Adaptive thinking is the recommended alternative on models that accept it.